`claude-opus-5-5-fast`, `claude-fable-5-2-fast` and `claude-mythos-5-2-fast` are the fast mode model IDs on Claude in Microsoft Foundry. They correspond to Claude Opus 5.5, Claude Fable 5.2 and Claude Mythos 5.2, in that order, and each is the regular model ID followed by `-fast`. Fast mode runs the same model with up to 2.5x higher output tokens per second at premium pricing. A request uses it on Foundry by going to a deployment of one of these IDs, without including the `speed` field.